**Some eval attempts errored out and produced no score. Can I leave them out when checking my hill-climb budget?**

Count them, because failed spend is still spend. When you track a Claude eval hill-climb against a budget, cumulative spend has two parts:

```text
cumulative spend = sum(cost_usd) over every vN/results.jsonl
                 + billed usage on failed attempts in each variant's errors.jsonl
```

Here `vN/` is the directory for each round's variant, `results.jsonl` holds its per-case results, and `errors.jsonl` is the sidecar file where failed attempts are recorded with the `usage` that was billed for them. Summing only the results files misses that second part. Derive the total from these files whenever you need it, and never keep it as a counter that you maintain by hand or in code.